A bakery owner in a small town loses half a day each week hopping between apps to research trends, write a script, design a cover and post it. ChatPlace built Virale, a content agent made with Claude Code, for that chore. According to Anthropic's case study, Virale scans live Instagram data in the creator's niche, language and country to find what is performing this week. It then runs the full production sequence in one conversation: niche research, script writing, cover image generation, chatbot creation and publication to Instagram. That workflow used to require five separate tools and several hours, and it now runs from a single chat thread.